**Code review: a Python chargeback script for claude.ai projects**

A colleague submitted this script to bill departments from the Usage and Cost Analytics API's beta project tag reports for Claude Enterprise. The Analytics API key comes from `ANTHROPIC_API_KEY`.

```python
import anthropic

client = anthropic.Anthropic()

rows = client.beta.organization.analytics.cost.list(
    starting_at="2026-11-01T00:00:00Z",
    ending_at="2026-12-01T00:00:00Z",
    group_by=["claude_project_id", "tags.claude_project[cost_code]"],
    limit=1000,
)

for row in rows:
    code = row.group.tags["claude_project"]["cost_code"]
    print(f"{code}: ${row.cost.list_amount}")
```

**The request is correct.** It covers November 2026 and groups by project and by the project tag whose key is `cost_code`. Anyone reusing it with another tag should change `cost_code` and keep the literal `claude_project`.

**The tag lookup is fragile.** Some usage has no project or no tag value, so direct indexing is unsafe. Fall back to an empty dictionary and use `.get()`.

**The wrong amount is billed.** `list_amount` is priced at list rates. For charging departments, use `amount`, which is after discounts and before credits. Tell recipients that it might not equal the invoice, and that on seat-based Enterprise plans both fields exclude seat-covered usage.

**The unit is wrong.** Printing a dollar sign before the raw value overstates cost a hundredfold. The field is a decimal string in cents, so `"86400.000000"` means $864.00 USD.

Suggested replacement for the loop:

```python
from decimal import Decimal

for row in rows:
    tags = row.group.tags or {}
    code = tags.get("claude_project", {}).get("cost_code")
    dollars = Decimal(row.cost.amount) / 100
    print(f"{row.group.claude_project_id}, {code}: ${dollars:.2f}")
```

The revised line also prints `claude_project_id`, since several projects can share one code. Each row further offers `starting_at`, `ending_at`, `cost.currency`, and `cost.requests` if the output needs them.